**Q: Already have vector search for my agent. Why add keyword search?**

Embeddings blur exact names, IDs and codes, and full-text search catches them. The Claude Cookbook's MongoDB Atlas example for Claude Managed Agents adds MongoDB's `$search` stage, which uses BM25 ranking for keyword and phrase matching over text fields. The Python builder is short:

```python
def build_lexical_pipeline(query, *, limit, search_index=SEARCH_INDEX_NAME) -> list[dict]:
    return [
        {"$search": {"index": search_index, "text": {"query": query, "path": LEXICAL_PATHS}}},
        {"$limit": limit},
        _project_stage(),
    ]

hits = list(coll.aggregate(
    build_lexical_pipeline("cash deposit just under the reporting threshold", limit=3)
))
```

`LEXICAL_PATHS` holds the searchable fields, `SEARCH_INDEX_NAME` names the Atlas Search index, and `_project_stage()` selects the fields to return.